To decide whether Claude's mesh-checking script worked, a 3D-printing storefront searches the printed output for the word "error". A customer model named `error_cube.stl` now fails every time. Claude's code execution tool reports the outcome of a Bash command directly, so text matching is unnecessary. Each `bash_code_execution_result` has a `return_code` that is 0 for success and non-zero for failure. Output from successful execution appears in `stdout`, while `stderr` holds the error messages when execution fails.

```json
{
  "type": "bash_code_execution_result",
  "stdout": "error_cube.stl: watertight",
  "stderr": "",
  "return_code": 0,
  "content": []
}
```

This object is the `content` of a `bash_code_execution_tool_result` block. The storefront branches on `return_code`, shows `stdout` to the customer when it is 0, and logs `stderr` otherwise.